A `thinking` block returned by Claude Sonnet 5.6 through the Messages API contains, by default, a signature and no text. Two kinds of content are hidden as a result. One is the model's reasoning. The other is its progress updates, the notes that it writes between tool calls. Getting text in these blocks requires setting `display` in the thinking configuration.